**Getting a plugin onto every desk without asking anyone to click**

Marisol runs IT for a shipping firm whose office computers can't reach a git server or an HTTPS file host. She copies the company's plugin into `org-plugins/`, the system-wide folder that Claude Desktop on 3P loads organization plugins from. It shows up on the **Plugins** page, but half the dispatchers never install it, and she is tired of sending reminder emails.

The fix is one field. An administrator makes a directory plugin install automatically for every user by setting `installationPreference` in that plugin's manifest, `.claude-plugin/plugin.json`:

```json
{
  "name": "dispatch-helper",
  "version": "1.0.0",
  "description": "Dispatch desk assistant",
  "installationPreference": "auto_install"
}
```

The value `"required"` also installs automatically and hides **Uninstall**. The change applies at the next sync, at launch or when a session starts. Directory plugins are available in the Claude tab; Code sessions don't load their skills, commands, sub-agents, or hooks.